`gcloud auth application-default print-access-token` supplies the credential for a List Workspace Rate Limits request on Google Cloud (Anthropic managed). The command prints a Google Cloud access token, and the curl request places that output in the `Authorization` header:

```bash
-H "Authorization: Bearer $(gcloud auth application-default print-access-token)"
```

This access token authenticates the call where a request to `api.anthropic.com` would send an Anthropic API key. The endpoint lists a workspace's rate limits.